"My postdocs love it, but I have no time," a lab head says when a colleague suggests trying an AI coding tool. Professor Daniel MacArthur of the Garvan Institute told Anthropic he had heard much the same from a lot of research leaders. His response was that these leaders are actually the people who can benefit most. They already have deep experience in carefully designing research questions and interpreting complex results, which he called exactly what's needed when working with agent-based approaches. His practical suggestion was modest in time: he said it was hard to imagine a higher-leverage activity right now for a lab head than spending a few afternoons getting up to speed with a system like Claude Code.